Tonight's import for a ski resort's crew-training board should leave a bookmark so that tomorrow's import knows where to pick up. The developer is unsure how to sort the Claude Academy records so that "the last one I saw" means something.

Sort the Admin API's enrollments list by change time, ascending. An enrollment is one member's record in one course, and with these Python SDK arguments the one that changed longest ago comes first:

```python
import anthropic

client = anthropic.Anthropic()

enrollments = client.organization.academy.enrollments.list(
    order_by="updated_at", order="asc", limit=1000
)
```

In this order the most recently changed enrollments arrive last, so the next run can start at the last enrollment that this run read. Its `updated_at` is the bookmark, passed later as `updated_at_gte`; that filter can also return unchanged enrollments. The call needs a Claude Enterprise organization without HIPAA readiness enabled and an Enterprise Admin API key with the `read:academy` scope.